A grant-writing tool has a "finish this later" button. A user leaves a long proposal half-generated on Friday afternoon and expects to pick it up on Monday. The tool relies on Resumable Messages, the beta feature of the Claude API in which a paused response returns a resumption token that a later request sends back in `resumption.token`. That token expires after 24 hours, so Friday's token is no longer valid on Monday.

The developer can design around this limit. One way is to send the resuming request within the 24 hours, while the last token still works. For longer gaps, the tool should also store any incomplete text alongside the request and the complete blocks, because it may have to continue without a token.